A client certificate or a bearer token: those are the two ways a self-hosted Claude Managed Agents server can prove itself to the assertion callback used for short-lived model gateway tokens (`oauth_exchange`). For a token stored in a file, choose `bearer_file` and give the path as `token_file`. For a certificate, choose `mtls` and give both `cert_file` and the private key's `key_file`. To name the certificate authorities that the server trusts for the callback, you can add a PEM path as `ca_file`. Every key sits under `inference.credentials.assertion.auth`, and the required choice is `inference.credentials.assertion.auth.type`.